Forcing a tool call is unavailable in the Claude API when a request's thinking type is `enabled`. Such a request can carry `tool_choice: {"type": "auto"}`, which is what applies by default, or `tool_choice: {"type": "none"}`, and nothing else is supported. The mode that imposes this limit is manual extended thinking, the legacy mechanism written as `thinking: {"type": "enabled", "budget_tokens": N}`, where the budget sets a target for how many tokens go to thinking.